**`inferenceStreamIdleTimeoutSec`**

`inferenceStreamIdleTimeoutSec` was added in Claude Desktop v1.44121.1 (2026-09-02) for third-party (3P) deployments, for the gateway provider only. It set how many extra seconds Chat, Cowork, and Code sessions waited for model output on a streaming response that was sending only keep-alive pings. The range was 300 to 1800, with a default of 300. It was meant for gateways that send keep-alives while the upstream model is silent.